A hosted MCP server, workflow skills and slash commands come together in a single Claude marketplace plugin for social publishing. The server is the A1 Lane MCP server, and the plugin that bundles it with the skills and commands shares its name, A1 Lane. The plugin's stated purpose is to draft, schedule and publish social posts and videos.